**400 error after adding top-level `cache_control` to a request with four markers**

*Our Claude request already had `cache_control` on four content blocks and worked fine. Adding the top-level field broke it. Are the two styles incompatible?*

They are compatible, but you have run out of slots. A request has 4 cache breakpoint slots. Each block carrying `cache_control` is an explicit breakpoint, and automatic caching (the top-level field, which targets the last cacheable block) takes one slot from that same pool. With 4 explicit block-level breakpoints in place, nothing is left for the automatic one, and the Claude API returns a 400 error.

Either cut the explicit breakpoints to three or fewer, or drop the top-level `cache_control` and keep your four explicit ones.